Should Claude act in Google Cloud as a service account you create, or as its own federated identity with IAM roles granted straight to it? Both are supported, so a service account is optional. The federated identity is the one Claude gets by exchanging its short-lived token at your workload identity pool. An admin answers this question first, before beginning to set up a Google Cloud identity connection for Claude Tag.